**Q: Turns 1–30 became a summary, and turns 31–35 went back untouched. Why did thinking break in the five I didn't edit?**

Their thinking was produced with turns 1–30 present in full. On Claude models with preserved thinking, such as Claude Fable 5.1, a `thinking` block's `signature` records the system prompt, the tools and every message before the block. Replacing those earlier messages with a summary changes that record, so the check fails on the kept turns even though their own text is verbatim. This pattern is called keep-tail compaction. It has no append-only client-side form without the `compact-2026-09-04` beta (on-demand compaction), so adjusting how many turns you keep won't make the retained thinking pass.